# Decision guide: where to look when the local Microsoft 365 connector misbehaves

In Claude Desktop on 3P, the local Microsoft 365 connector is the built-in server that calls Microsoft Graph from the user's device. Its connector and tool errors come from configuration, permissions, or the network. The questions below tell you which one to investigate.

**Is the connector listed in settings?**
If it isn't, investigate configuration. Claude Desktop rejected the managed entry when it parsed the configuration. Search `main.log` in the Claude Desktop logs directory for the line that names the dropped entry. If the tools of every plugin's MCP servers are blocked at the same time, suspect the `sensitivityLabels` list: an invalid list has that effect when its entry was the only one in `managedMcpServers`, and the block lasts until it's fixed.

**Do tools run but return a permission error or Graph `403`?**
Investigate permissions. The tool needs a scope that has no consent on the Entra app registration, or that an explicit `scope` list in the entry omits. Put the scope in both places and grant admin consent.

**Do search, mail, calendar, and Teams work while Word or PowerPoint files can't be read?**
Investigate the network. The host that serves the file's PDF version is being blocked by a firewall or proxy, and allowing `*.svc.ms` is the fix.

**Is `*.svc.ms` already allowed, with the files still unreadable?**
Stay with the network. The firewall's or proxy's log shows which host was blocked, and you should allow that host. If you set `egressProxyPacUrl`, also follow Anthropic's guidance for a pinned proxy that fails.